Usage can keep showing up under an archived classic project in claude.ai even after that project has been upgraded. This is expected, because a chat or session begun before the upgrade is still counted against the classic project and the project tags (beta) on it. The upgraded project normally inherits those same tags. When the upgrade took place on or before November 30, 2026, check the upgraded project, as its tags might have to be added a second time.